**Claude's streamed thinking comes in bursts, and some deltas are blank. Is my connection dropping data? I currently hide a block as soon as I see a blank delta.**

Neither symptom points to lost data. The Claude API stream handles content in batches, so a large piece of thinking text can land between small ones. Uneven chunk sizes are normal.

Your hiding rule needs a fix, though. A `thinking_delta` event with an empty string can occur in a block that also contains text in other events, so one blank delta doesn't show that the block is empty. Accumulate all the deltas for the block, and judge whether it has text only after its `content_block_stop` event arrives.